**`XDG_DATA_HOME`, `XDG_STATE_HOME`, `XDG_CACHE_HOME` and `CLAUDE_CONFIG_DIR` in a Claude Code install**

Each of these environment variables, when set in your shell, redirects part of what the Claude Code install writes on macOS and Linux:

* `XDG_DATA_HOME` sends versions to `$XDG_DATA_HOME/claude/versions/` in place of `~/.local/share/claude/versions/`.
* `XDG_STATE_HOME` replaces `~/.local/state/claude/`, the lock file directory, with `$XDG_STATE_HOME/claude/`.
* `XDG_CACHE_HOME` replaces `~/.cache/claude/`, which holds staged downloads, with `$XDG_CACHE_HOME/claude/`.
* `CLAUDE_CONFIG_DIR` moves the global config file from `~/.claude.json` to `$CLAUDE_CONFIG_DIR/.claude.json`.